A wedding photography studio gives its agent a function labeled "Handles galleries." The developer wants calls to it screened for risk but cannot find where the setting belongs, since the function is not part of any toolset.

For a custom tool in Claude Managed Agents (beta), `permission_policy` goes inside the tool's own definition. Under `auto`, the server determines whether to allow, deny or ask about each call, and it relies on the tool's name and description. The description should therefore say what the tool changes:

```python
tool = {
    "type": "custom",
    "name": "delete_gallery",
    "description": "Permanently delete one client photo gallery and all of its images.",
    "input_schema": {
        "type": "object",
        "properties": {"gallery_id": {"type": "string", "description": "The gallery ID"}},
        "required": ["gallery_id"],
    },
    "permission_policy": {"type": "auto"},
}
```

The studio's Python application runs the tool itself, so it must check each call's outcome first. `auto` is not a human checkpoint; `always_ask` fits if someone must review each deletion.